**Model graders: consistency**

Model graders, which use another AI model to assess the quality of an output in a prompt evaluation, come with a caveat: they can be somewhat inconsistent. Claude Academy's Claude with Amazon Bedrock course notes this limitation for model graders as a class. It still presents them as a starting point for measuring prompts and improving them in a systematic way.